**What's the install command for Claude Managed Agents sandboxes on Kubernetes, and how can I tell it worked? On GKE my warm pool says READY 0.**

Install the `cma-sandboxes` chart from its OCI address, with your settings file and the release's version:

```sh
helm install cma oci://us-docker.pkg.dev/anthropic-public-registry/sandboxes/charts/cma-sandboxes --version <version> --namespace cma -f cma-values.yaml --wait
kubectl -n cma get sandboxwarmpool cma-sandbox
```

`--wait` holds the command until the dispatcher is ready. The second command shows the warm pool, the pods kept ready ahead of sessions. READY should reach 2 with the upstream Agent Sandbox controller. On GKE it stays 0, so your output is expected: the pool there is empty, and each session's sandbox is created when its first work item arrives. Also run `cma-dispatcher preflight` to check the install.